The cold-start-interview skill in Anthropic's corporate-legal plugin instructs Claude, once the practice profile has been written, to ask "Want to see what I can help with?" If the user says yes, Claude shows a specific list of what the plugin does rather than a generic template. The single offer addresses two gaps: the user may not know what to do first, and may not know what the plugin can do. Claude skips the step when the user already named a concrete first task during the interview.